**Q: I'm new to the Maven Bio plugin for Claude and I'm no database person. Do I have to learn a query syntax first?**

No. The Maven Bio listing in the Claude marketplace says that users ask in plain language. It describes three steps that follow a question: Claude resolves the entity (works out which drug, company or other item is meant), pulls the canonical records, and then reads the primary source. The listing gives examples of the results. A landscape query returns the programs in a given indication. A claim about an approval traces back to the FDA letter itself, which is the primary source in that case.